**I added `argument-hint` to my Claude Code skill. That defines the variables I can use in the body, right?**

It doesn't. `argument-hint` is display text: Claude Code shows it during autocomplete to indicate what the skill expects, for example `[issue-number]` or `[filename] [format]`.

Named variables come from a separate `SKILL.md` frontmatter field, `arguments`. It declares named positional arguments, written as a space-separated string or a YAML list, and you refer to each one in the skill content with `$name` substitution. Names are matched to positions in order. In this skill the first argument fills `$filename` and the second fills `$format`:

```yaml
---
name: convert
argument-hint: "[filename] [format]"
arguments: filename format
---

Convert $filename to $format.
```